An engineering manager, Tomasz, has to plan several weeks of training for four developers who will build on Claude through Google Cloud's Vertex AI. He started drafting his own syllabus in a spreadsheet but is unsure which topics belong in it or in what order.

The Claude Academy course "Claude on Google Cloud" already supplies that outline. It is organized into eight topic modules:

1. Accessing Claude with the API
2. Prompt evaluation
3. Prompt engineering techniques
4. Tool use with Claude
5. Retrieval Augmented Generation
6. Features of Claude
7. Model Context Protocol
8. Agents and workflows

A Final assessment follows the eighth module. Tomasz can replace his draft with this sequence and assign the modules across the weeks that he has available.